**How does the Claude Cookbook summarization guide get its eval results into Python, and which models are those results for?**

The guide "Summarization with Claude," published August 7, 2024, evaluates summaries with Promptfoo, an open source LLM evaluation toolkit, and then reads the output into a pandas DataFrame:

```python
import pandas as pd

df = pd.read_csv("data/results.csv")
```

The `data/results.csv` that ships with the guide is a recorded run, and it compares two older models: Claude 3.5 Sonnet and Claude 3 Haiku. If you run the analysis on that file without re-running the eval, the charts and statistics you see describe those two models, not the current Claude models used elsewhere in the notebook.